**Q: How do I deploy Reg Monitor, and what events do I send it?**

Reg Monitor, the regulatory-feed Managed Agent template in Anthropic's claude-for-legal repository, needs two environment variables and one script call:

```bash
export ANTHROPIC_API_KEY=sk-ant-...
export GDRIVE_MCP_URL=...
../../scripts/deploy-managed-agent.sh reg-monitor
```

The script uploads skills, creates the leaf workers, and calls `POST /v1/agents` with the resolved config.

Sample steering events, the messages that direct a run, are in the template's `steering-examples.json`. There are three. The first is the one used for the default weekly sweep of the feeds. The other two cover a targeted deep check on a specific development and a gap analysis on an item that has been flagged.